**Q: How do I see what a role in my Claude organization is actually allowed to do, via the API?**

Call the List RBAC Role Permissions endpoint of the Claude API: `GET /v1/organizations/rbac_roles/{rbac_role_id}/permissions`. It lists the permissions that one RBAC (role-based access control) Role grants. You identify the role by putting its ID in the `rbac_role_id` path parameter.

```bash
curl https://api.anthropic.com/v1/organizations/rbac_roles/$RBAC_ROLE_ID/permissions \
    -H 'anthropic-version: 2026-10-21' \
    -H "Authorization: Bearer $ANTHROPIC_API_KEY"
```

Check your organization type before building on it. The RBAC Roles API, which this endpoint belongs to, is available to Claude Enterprise organizations only. Each item in the response pairs an action with the resource that the action applies to.